**A session with no proxy variables**

No `HTTPS_PROXY` or `HTTP_PROXY` and a direct connection is the default outcome in Claude Desktop on 3P when two things are true. The operating system reports a direct connection for the inference endpoint (the gateway URL or provider endpoint) at session start, and it has not named an `http://` or `https://` proxy for that same endpoint at any point since Claude Desktop was started. The component that goes without the variables is the agent, the Claude Code engine behind the session.